**The other side sent back a revised copy of our agreement. My understanding is that the Propper plugin can tell me what differs, even small things like an amount or a section number. Correct?**

Correct. The Propper plugin in the Claude marketplace includes a skill named compare-contract-versions, which compares two versions of the same agreement and reports exactly what changed. Its listed coverage includes clauses that were added, removed or reworded; amounts, dates and party names that were altered; and sections that were renumbered. Both of your examples fall within that list. The skill works on two versions of one agreement, so in your case the pair would be the copy you sent and the revised copy you received.